**Post-incident review: an inventory agent that acted on the wrong responses (Claude API, Python)**

**Summary.** A warehouse team's agent, written with the Anthropic Python SDK and calling Claude Opus 5.6 (`claude-opus-5-6`), passed every response to its tool executor without first checking why generation had ended. Some stock updates were attempted from output that should have been thrown away, and some long reports were saved half-written.

**Root cause.** The loop never read `stop_reason`, the response field in which the Claude API states why the model stopped generating. Seven values are possible: `end_turn`, `max_tokens`, `stop_sequence`, `tool_use`, `pause_turn`, `refusal` and `schema_enforcement_failed`. The agent treated all seven alike.

**Finding 1: bad stock updates.** The affected responses carried `schema_enforcement_failed`. That value says the output never matched the schema that the team had supplied. The correct handling is to discard the output and run no tools from that response.

**Finding 2: cut-off reports.** These ended with `max_tokens`, meaning that generation reached the request's `max_tokens` limit. The remedies are a higher limit or streaming.

**Finding 3: abandoned jobs.** A few runs were marked complete on `pause_turn`. This value, which occurs in agentic flows, means that the model paused and the turn can be resumed.

**Actions taken.**

1. The executor now runs only when `stop_reason` is `tool_use`, the signal that Claude wants to call a tool. After executing the tool, the loop continues the conversation.
2. A guard sits ahead of the executor:

```python
if response.stop_reason == "schema_enforcement_failed":
    return None  # discard the output, run no tools
```

3. Report requests were given a larger `max_tokens`.
4. Paused turns are resumed instead of being closed.